**Customizing keys on the `/effort` slider**

Typing `/effort` on its own, without arguments, brings up a slider in Claude Code. Two of its keys, Enter and Escape, are fixed, so no entry in your keybindings file changes them on this slider. For the slider's rebindable actions, write a block whose `context` is `EffortSlider`. The example below uses `effortSlider:thisSessionOnly`, which needs Claude Code v2.1.257 or later:

```json
{
  "bindings": [
    { "context": "EffortSlider", "bindings": { "o": "effortSlider:thisSessionOnly" } }
  ]
}
```